A four-point scale can express how confident Claude is that a user's message needs moderation. In Anthropic's Python example for the Claude API, 0 means no risk, 1 means low risk, 2 means medium risk and 3 means high risk, all judged against the unsafe categories the developer defined. The function that builds this prompt and returns the grade is `assess_risk_level`, called like this:

```python
risk_level, violated_categories, explanation = assess_risk_level(
    comment, unsafe_categories
)
```